Tomasz maintains a small internal tool that sends coding tasks to Claude Sonnet 5.6 through the Claude API. He reads that the model's guesses about how long a task will take have improved, and he wonders what produced the change, since he edited none of his own prompts.

The mechanism is a short note that the API adds to the system prompt, the set of instructions given to the model ahead of the conversation. The note tells Claude Opus 5.6 and Claude Sonnet 5.6 about how fast they write. According to Anthropic's changelog entry of December 21, 2026, this information brings their estimates of how long their own work will take closer to the actual time. The note comes from the API itself, which is why Tomasz did not have to write it.